A contractor builds an internal inventory assistant for a client and also has his own Anthropic login. He clicks a Claude Console link to begin safeguards setup and doesn't recognize the workspaces he sees.

Console links open in whichever Anthropic organization the browser is signed in to. When setting up Enterprise Frontier Safeguards (beta) on Claude Models on Google Cloud (Anthropic managed), enter through Google Cloud before following such links:

1. Open [Claude Platform](https://console.cloud.google.com/agent-platform/claude-platform) in the Google Cloud console and select the project.
2. Select **Anthropic managed**.
3. Click **Open Claude Console**.

To verify the organization, go to **Settings** > **Organization**. The **Google Cloud project number** row must match the project's number, which is a different value from the project ID. If the row is absent, he is probably in another organization.